**Questions and answers: finding contacts with lead-finder**

*Does the skill search for people by name?*

No. The sourcing guide for lead-finder, a skill in Anthropic's Small Business plugin, has Claude pull contacts by title rather than by name when it searches with Apollo.

*Which titles are worth searching?*

For small and medium business (SMB) targets, the guide names five decision-maker titles: owner, president, general manager, operations manager and facilities manager.

*Are those five titles enough for every trade?*

They may not be, because titles vary enormously by trade. Claude is told to look at what the business owner's existing contacts are called and to search for those titles.

*Where do contacts come from when no data provider is available?*

Four places are listed. Company websites have team and about pages. Some public filings name officers. Association member listings often include a named contact. Review responses are frequently signed by the owner of the business.

*What happens when none of those places yields a name?*

The company remains on the list and its contact is marked unknown. The guide tells Claude not to drop a good-fit company just because the name is missing, since the owner who asked for the list may already know them.